A data engineer at an online marketplace keeps getting the same messages about the orders table: where it lives, how fresh it is, what it joins to. She wants those answers written down in the skill that teaches Claude about her warehouse.

The data-context-extractor skill, in the data plugin of Anthropic's anthropics/knowledge-work-plugins repository, defines what such a write-up contains. Under its Reference File Standards, table documentation should include seven items:

- **Location**: the full table path
- **Description**: what the table contains and when to use it
- **Primary Key**: how to uniquely identify rows
- **Update Frequency**: how often data refreshes
- **Key Columns**: the important columns, laid out as a table
- **Relationships**: how the table joins to others
- **Sample Queries**: common query patterns

Her three recurring questions map to Location, Update Frequency and Relationships.